Do you need to update code to keep US-only inference if your organization opted out of global routing under the older Claude Platform setting? No. All requests using your workspace's keys continue on US-based infrastructure, and legacy models see no pricing impact from the change. The behavior carries over because the workspace was migrated automatically to these data residency settings:

| Setting | Migrated value |
| --- | --- |
| `allowed_inference_geos` | `["us"]` |
| `default_inference_geo` | `"us"` |